**Q: After a Claude Desktop update, tools in local Code sessions can't reach GitHub. Our firewall blocks GitHub directly, and we use a PAC file for proxy selection. Where should I look?**

Look at what your PAC script answers for GitHub hosts. Claude Desktop v6.28899.2 (2026-11-19) changed how `egressProxyPacUrl` and system PAC files worked in local Code sessions in third-party deployments, except on the Claude API. Where the script answered `DIRECT` for a GitHub host, tools could skip your proxy. They then failed if the firewall blocked GitHub.

The fix is in the script: for each host that should stay on the proxy, have it return your proxy instead of `DIRECT`.